The maintainer of an open-source command-line tool for summarizing Git histories keeps a hand-edited table of what each Claude model can take in and produce. Each new release brings a pull request to update it, and Claude Fable 5.2 (`claude-fable-5-2`) has just prompted another one.

Claude Platform offers a way to retire the table. The Models API lets an application query a model's limits and capabilities programmatically, and that includes Claude Fable 5.2. The tool can ask the API for the values it needs instead of trusting numbers that a contributor typed in.

For Claude Fable 5.2, the published limits are a context window of 1M tokens and a maximum output of 128K tokens. The maintainer doesn't merge those as new constants. The tool is changed to query the Models API and to size its batches of commits from the answer.